A marketing lead at an outdoor-gear retailer has spent an afternoon clicking through settings screens and wonders whether she could just describe what she wants in plain sentences. Her company already uses Faraday, a customer context platform, and the Claude marketplace lists a Faraday connector for this kind of work. The connector lets Claude configure and operate a Faraday account in natural language, from the first configuration through deployment.

She needs a Faraday account to use it, and https://faraday.ai has more information about the platform. With the connector added through the listing's "Add to Claude" button, she can ask Claude to handle four kinds of work in her account: ingesting data, defining populations, modeling behavior, and delivering per-person fields and predictions.